**Finding the profile that inference requests must name**

When an Anthropic Workspace has a user profile attached, each inference request sent through that Workspace has to name the profile. Terraform can reveal both whether a profile is attached and which one it is: a null value means that there is none, and any other value is the profile's ID. The attribute to read is `user_profile_id` on the `anthropic_workspace` data source of the Anthropic Terraform provider.